# Decision guide: which join token field should a Zoom Linux bot set?

A bot using the Zoom Meeting SDK on Linux joins through a `JoinParam` whose `userType` is `SDK_UT_WITHOUT_LOGIN`. It fills `meetingNumber`, `userName` and `psw` inside `join_param.param.withoutloginuserJoin` and then calls `meeting_service->Join(join_param)`. The Meeting SDK Linux scenarios guide, part of the partner-built Zoom plugin in Anthropic's knowledge-work-plugins repository, cautions that exact field names must be checked against the SDK version in use. The token fields, which hold either an OBF token or a ZAK token, are its example of fields to verify.

**Does your SDK have `app_privilege_token`?** The guide lists it for v5.15+, and it takes an OBF token.

**Does it have `onBehalfToken`?** Some versions do, and this field also takes an OBF token.

**Do you need another route?** `userZAK` accepts a ZAK token as the alternative.

**Should the choice happen at compile time?** Define your own macros to record which field exists, and let the preprocessor select the assignment. Here `params` refers to `join_param.param.withoutloginuserJoin`:

```cpp
#ifdef HAS_APP_PRIVILEGE_TOKEN
    params.app_privilege_token = token;
#elif defined(HAS_ON_BEHALF_TOKEN)
    params.onBehalfToken = token;
#else
    params.userZAK = token;
#endif
```

**What if one authentication method fails?** One of the guide's four resilience patterns is to keep fallback methods, ordered OBF → ZAK → password-only. The other three are to check `CanXXX()` before calling `XXX()` every time, to detect capabilities instead of assuming them, and to adapt behavior using error codes.